`IChatMsgInfoBuilder`, the chat message builder of the Zoom Windows Meeting SDK, has five style methods that take an attributes argument ahead of the start and end positions. `SetFontColor(FontColorAttrs, start, end)` sets font color, `SetBackgroundColor(BackgroundColorAttrs, start, end)` sets background color, and `SetFontSize(FontSizeAttrs, start, end)` sets font size. `SetInsertLink(InsertLinkAttrs, start, end)` inserts a hyperlink, while `SetParagraph(ParagraphAttrs, start, end)` sets the paragraph style to H1, H2 or H3. The partner-built Zoom plugin's Windows chat example shows the link case:

```cpp
InsertLinkAttrs linkAttrs;
linkAttrs.insertLinkUrl = L"https://zoom.us";
builder->SetInsertLink(linkAttrs, 10, 22);
```